The handover note for a language school's Java essay-feedback tool lists two items: a Claude API key, described as not limited to one workspace, and an id that begins with `wrkspc_`. The new developer knows where the key goes but not the id.

When a key is not scoped to one workspace, the Anthropic Java SDK client names the workspace in a header called `anthropic-workspace-id`. Use the builder form, keep reading credentials from the environment with `.fromEnv()`, and set the header with `.putHeader(...)`:

```java
import com.anthropic.client.AnthropicClient;
import com.anthropic.client.okhttp.AnthropicOkHttpClient;

AnthropicClient client = AnthropicOkHttpClient.builder()
    .fromEnv()
    .putHeader("anthropic-workspace-id", "wrkspc_...")
    .build();
```

The id from the note replaces `wrkspc_...`, and the key goes in the `ANTHROPIC_API_KEY` environment variable.